**Is any piece of a Claude Enterprise MCP tunnel still in beta, or can I treat the whole install as finished?**

One dependency is in beta: the tunnel certificate API. An MCP tunnel lets claude.ai use a private Model Context Protocol (MCP) server as a custom connector, and a typical install runs three parts in your network: `tunnel-client`, `mcp-proxy`, and `setup`. The `setup` component creates the proxy's server certificate and the certificate authority (CA) that signs it, adds that CA to the tunnel with a setup token, and renews the certificate on scheduled runs. It uses the beta tunnel certificate API. The exception is an install where you use your own certificates, since `setup` doesn't use that API in that case.